Offering Enterprise Frontier Safeguards (EFS) to customers on Claude Platform takes Anthropic's approval plus a setup that is done once. Approval doesn't always extend to a promptable offering. An Organization Admin performs every step in the organization that carries customers' traffic, and follows them in order because some settings can't be undone. Companies on Amazon Bedrock use that platform's separate procedure, while those on other platforms begin with the EFS availability information.